**Q: The Verification Portal never asked me anything about health data. How does the PHI record for EFS get created, then?**

Ask your Anthropic account team to add it. Enterprise Frontier Safeguards (EFS, beta) on Claude Models on Google Cloud (Anthropic managed) requires a record that your organization doesn't process protected health information (PHI). You follow the portal's prompts when it asks about PHI, and you go through the account team when it doesn't.

One group should take neither route for its existing organization. A company with both a Business Associate Agreement (BAA) with Anthropic and Legacy Zero Data Retention (ZDR) shouldn't confirm that its current organization is free of PHI, whether in the portal or through the account team. That company should use EFS in a new organization.